The message "Hi!" could reach a language model such as Claude in several forms. It could be passed as a string, as a list of characters (`[ 'H', 'i', '!' ]`), or as one standard number per character (`[ 72, 105, 33 ]`). Language models use none of these three. What they receive is still a list of numbers, but each number stands for a chunk of text from a learned vocabulary. Such a chunk, with its ID, is called a token.